**Q: Our collector uses rotating tokens, and Claude Code exports to it over gRPC. Can a script supply the auth headers?**

Not over gRPC. Claude Code can run a script that generates OpenTelemetry export headers, for enterprise environments that need dynamic authentication, but these dynamic headers apply only to the `http/protobuf` and `http/json` protocols. With `grpc`, Claude Code uses only the static headers variables: `OTEL_EXPORTER_OTLP_HEADERS` and its per-signal variants. A static header looks like this:

```bash
export OTEL_EXPORTER_OTLP_HEADERS="Authorization=Bearer your-token"
```

For script-generated tokens, set `OTEL_EXPORTER_OTLP_PROTOCOL` to `http/protobuf` or `http/json` and name your script in the `otelHeadersHelper` setting.